**Q: Which tools does the Taplio plugin give Claude for working with LinkedIn drafts? I want the exact names.**

Taplio's plugin for Claude includes eight tools for drafts and their scheduling:

- `create_draft`
- `get_draft`
- `list_drafts`
- `update_draft`
- `delete_draft`
- `schedule_draft`
- `unschedule`
- `publish_draft`

Note that `unschedule` is the only one of the eight without "draft" in its name, and that `list_drafts` uses the plural. These eight are part of the plugin's 19 tools. Although `schedule_draft` and `publish_draft` are in the set, Taplio states that nothing reaches LinkedIn until you grant Claude permission to schedule or publish.